# Choosing a model for computer use on Claude Models on Google Cloud (Anthropic managed)

A computer use agent on Anthropic's managed Google Cloud platform involves a model, a tool version and sometimes extra beta controls. The questions below narrow the choice.

**Does existing code send `computer_20251124`?** Computer use is supported here, but Claude Opus 5.6, Claude Sonnet 5.6, Claude Fable 5.2 and Claude Mythos 5.2 reject that tool version. With any of them, use `computer_toolset_20260801`. For other combinations of model and tool version, acceptance is unconfirmed, so run a test.

**Is the code being ported from Amazon Bedrock?** Bedrock is the single platform where Claude Fable 5.2 and Claude Mythos 5.2 don't reject `computer_20251124`. A port of such code to this platform has to change the tool version.

**Should effort change during the conversation?** Per-message `effort` is set through a system message's `output_config`. It is in beta here on these models:

- Claude Fable 5.2 and Claude Fable 5.1
- Claude Mythos 5.2 and Claude Mythos 5.1
- Claude Opus 5.6, Claude Opus 5.5 and Claude Opus 5
- Claude Sonnet 5.6 and Claude Sonnet 5.5
- Claude Haiku 5.5

All four models that need the newer toolset are on that list.

**Does the agent rely on thinking block-binding controls?** Their status on this platform is unconfirmed, as is that of Managed Agents webhooks, and both need testing first. If the plan also includes OpenTelemetry destinations for API spans, count on them only when the API tracing documentation names this platform.